A regional sales director at a packaging company notices that her reps spend much of their week preparing for calls and assembling reports, and she struggles to justify her forecast when the leadership team pushes back. She wants to know what Anthropic offers for a team like hers.

Anthropic's solutions page for this audience is called "Claude for sales," and its headline is "More pipeline, less prep work." It presents Claude as taking on the tedious work behind every deal so that sales teams can spend more time with customers. Anthropic makes two claims about the outcome, one for each role she cares about. Sales reps, it says, get time back every week for customers and for closing deals. Managers get a forecast they can defend.